**Prompt and agent hooks: concurrency limit**

Prompt hooks and agent hooks in Claude Code received a concurrency limit in version 2.1.312, released October 27, 2026. They were changed to run at most 24 at a time per session, a count that included sub-agents, plus at most 12 that had waited longer than their event's timeout. The same change set a floor on the hook `timeout` value, so that anything under 1 second counted as 1 second.